An admin deciding which tools Claude should reach first from Slack can look at the work their teams already do and pick the matching categories. The six that cover most of it are monitoring, issue tracking, go-to-market, data warehouse, code, and knowledge and docs. A tool outside those six can still be added, since having an HTTP API is what makes a service eligible as a Claude Tag connector.